**Questions and answers: when `ANTHROPIC_PROFILE` doesn't do what you expect**

`ANTHROPIC_PROFILE` names a stored credential profile for the `ant` CLI and the Claude SDKs.

**What happens if the name is mistyped?**
Current SDKs raise an error. Two older lines differ: TypeScript before 1.0 and PHP before 1.0 pass over the missing profile. In `ant`, the error began with 2.17.0 and applies unless `ANTHROPIC_API_KEY` or `ANTHROPIC_AUTH_TOKEN` is set. An earlier `ant` ignores the bad name, prints no note, and doesn't try the active profile. Its request carries no credential at all when no key, token, federation settings or platform settings are present.

**How do I get `ant` to use the profile while a key is exported?**
Unset the variables. This form does so for a single call:

```sh
ANTHROPIC_PROFILE=dev env -u ANTHROPIC_API_KEY -u ANTHROPIC_AUTH_TOKEN ant models list
```

**Is `ANTHROPIC_API_KEY=""` good enough?**
No. The blank value still takes precedence, and `ant` authenticates with an empty key.

**Why isn't my workspace ID reaching a federation exchange?**
Workload Identity Federation authenticates non-interactive workloads such as servers and containers. Without a profile, `ant` doesn't forward `ANTHROPIC_WORKSPACE_ID` into the exchange. For a federation rule that needs the ID, store it as `workspace_id` in a federation profile, then set `ANTHROPIC_PROFILE` to that profile's name.

**Why did a login profile I use daily stop authenticating?**
The refresh token saved by `ant auth login` expires eventually, however often it is used, because its lifetime doesn't slide. Repeating `ant auth login` under that profile is the thing to try first.